Two engineers at a solar-panel installer disagree. One wants to connect their quote-drafting service, which runs under an Azure managed identity, by pointing and clicking, and the other wants API calls. Both can be satisfied, because Workload Identity Federation for the Claude API needs the same three Anthropic resources either way: a federation issuer for the Microsoft Entra tenant, a service account, and a federation rule that matches the token's claims.

In the Claude Console, open the Workload identity page (`platform.claude.com/keys/workload-identity`), click **Connect workload**, and pick the **Microsoft Entra** tile. The wizard creates all three. The Admin API is the other route, and it takes identical issuer and rule values.

One wizard detail needs follow-up. It sets `max_jwt_lifetime_seconds` to `7500`, which must be raised afterwards to `86400` for managed identities. That longer limit keeps a leaked Entra token exchangeable for longer.